**Q: Can I point Claude Code at an API key for just one terminal session, without editing any config files?**

Yes. Set `ANTHROPIC_API_KEY` directly in the terminal, and it applies to the current session only.

macOS or Linux:

```bash
export ANTHROPIC_API_KEY='your-api-key-here'
```

Windows CMD:

```cmd
set ANTHROPIC_API_KEY=your-api-key-here
```

Windows PowerShell:

```powershell
$env:ANTHROPIC_API_KEY="your-api-key-here"
```

Keep the billing effect in mind. For as long as the variable is set, Claude Code uses the key ahead of your subscription, and usage is charged at API pay-as-you-go rates to the account tied to that key. This temporary approach is the recommended one for subscribers who need a specific key only occasionally.